Every test run of a marketing analyst's report skill has been graded, but the grades are scattered across separate folders. He wants one summary comparing runs with the skill against the baseline runs.

Anthropic's skill-creator skill, in the claude-plugins-official repository, includes an aggregation script for this. It is run from the skill-creator directory:

```bash
python -m scripts.aggregate_benchmark <workspace>/iteration-N --skill-name <name>
```

Here `<workspace>` is the `<skill-name>-workspace/` folder that holds results, and `iteration-N` is the round being summarized. The script produces two files, `benchmark.json` and `benchmark.md`. They report pass_rate, time and tokens for each configuration, such as with-skill and baseline. The figures come as mean ± stddev along with the delta, which gives the analyst the average, the spread and the difference between configurations.